Five categories of webinar work are illustrated with a sample prompt apiece on the Claude marketplace page for Livestorm. Setting up events falls under Event & Session Management, signing people up under Attendee Registration, ranking participants under Engagement & Lead Scoring, reviewing past numbers under Event Impact Analysis, and looking at organization roles under Team Management.